**Can I flip `applies_to_all_workspaces` off today and choose the workspace in tomorrow's apply?**

Make both changes together. With the Anthropic Terraform provider, you limit a federation rule by setting `applies_to_all_workspaces` to `false` and setting the rule's own `workspace_id` in the same apply:

```hcl
resource "anthropic_federation_rule" "ci" {
  # other arguments omitted
  applies_to_all_workspaces = false
  workspace_id              = "wrkspc_00000000000000000000000"
}
```

That `workspace_id` enables the rule in one workspace, and each `anthropic_federation_rule_workspace` resource enables it in one more. Afterward, review the rule's `workspace_ids` list. The rule is enabled only in the workspaces on it, and it can hold more than the one that you set.